A tailor's online shop wants a one-off test before committing to any library: a single cURL request asking Claude, through Google Cloud, to explain how to measure an inseam. The developer has the request body drafted and now needs a token to authenticate it.

For cURL calls to Claude Models on Google Cloud (Google managed), the gcloud CLI can supply one. Order matters, because the token command relies on the gcloud CLI's own login:

```bash
gcloud auth login
gcloud auth print-access-token
```

Running `gcloud init` works in place of `gcloud auth login` as the first step. This is a different route from the one the Anthropic SDK takes: the SDK client uses Application Default Credentials, which might need `gcloud auth application-default login`. The signed-in identity must hold an IAM role that includes `aiplatform.endpoints.predict`.